**Need failure counts per tool plus running cost for one Claude Managed Agents session. Do I compute that from events?**

The Console session viewer already has both (Developers and Admins only, under **Managed Agents** -> **Sessions**). Press `d` to toggle the Inspector, a side panel with five tabs: Session, Events, Tools, Resources and Threads. The **Tools** tab lists every configured tool with its call count, failures and median duration, and lets you jump to any call. The **Session** tab holds the session's details and metadata along with a chart of cumulative cost versus the budget. Pressing `d` again hides the panel.